Estimating what a reused prompt prefix costs on the Claude API requires knowing the model first. Reuse is billed at 0.025x base input on Claude Fable 5.2, Fable 5.1, Mythos 5.2 and Mythos 5.1, at 0.05x on Claude Opus 5.6, Opus 5.5, Sonnet 5.6 and Sonnet 5.5, and at the standard 0.1x on all other models. This model-dependent rate is the prompt caching cache read price, also listed as cache hits and refreshes.